**How do the three Claude Mythos versions line up for computer use?**

*I maintain a routing layer and need to know which platforms take Mythos 5.2, 5.1 and 5 for desktop control.*

Support for the computer use tool (screenshot, mouse and keyboard control) breaks down as follows, and each listing has the status available:

| Platform | Claude Mythos versions |
| --- | --- |
| Claude API | 5.2, 5.1, 5 |
| Claude Models on Google Cloud (Anthropic managed and Google managed) | 5.2, 5.1, 5 |
| Microsoft Foundry (hosted on Anthropic) | 5.2, 5.1, 5 |
| Amazon Bedrock | 5.1, 5 |
| Amazon Bedrock (bedrock-runtime) | 5.2, 5.1 |
| Claude Platform on AWS | none |
| Microsoft Foundry (hosted on Azure) | none |

Claude Mythos 5.1 is the only version that both Amazon Bedrock offerings list.